**Q: If one OEE component can't be calculated, surely it's harmless to treat it as 1.0 so we still get a total. Is that what the Claude for Manufacturing plugin does?**

No. The daily-production-report skill calls never substituting 1.0 for a missing component the rule that matters most. OEE is availability × performance × quality, and when one of these cannot be computed, Claude is told to report the components it has and say the composite is unavailable.

The rule applies the plugin's shared guidance in `absent-is-not-zero.md` to OEE, where the mistake fails in the flattering direction: multiplying by 1.0 treats an unmeasured value as perfect. The skill sums it up as "Absent is not zero, and absent is also not one hundred percent."